Running an assessment, generating a migration plan, and executing a transformation are three operations that a Claude marketplace plugin performs through an MCP server, with a human-in-the-loop checkpoint built into each stage. The server is the AWS Transform MCP server, and the plugin that connects to it is named AWS Transform.